**What belongs in `metadata.user_id` on a request that a linked customer pays for? Is a username like jane.doe fine?**

No, since that is a name. Send an opaque ID for the person, never a name, email address, or phone number. In Linked billing (beta on the Claude API), customer-paid requests carry the ID of the customer's user profile, and `metadata.user_id` additionally tells Anthropic which person in that company the request comes from. A Python example:

```python
client = anthropic.Anthropic()

message = client.beta.messages.create(
    model="claude-opus-5-6",
    max_tokens=1024,
    messages=[{"role": "user", "content": "Hello, Claude"}],
    betas=["user-profiles-billing-2026-10-01"],
    user_profile_id="uprof_01HV9Z",  # the customer's profile
    billing_policy={"type": "billing_policy", "bill_to": "user_profile"},
    metadata={"user_id": "p_7f3a91"},  # opaque ID for the person
)
```